Anthropic's privacy-legal reg-gap-analysis skill, found in the claude-for-legal repository, describes each of its regulation categories in a few words. A baseline data-protection or privacy law gives broad coverage of a jurisdiction's personal data practices. A sector-specific overlay applies to areas such as health, finance, children, education and employment. An AI-specific regime concerns transparency, impact assessments or governance for automated decision-making. These are three of the six rough categories the skill uses when scoping a new regulation.